**Migration checklist: moving an advised agent to Claude Fable 5.2**

A Claude Managed Agents (beta) agent runs on `claude-sonnet-5-6` with `claude-opus-5-6` as its advisor, the model that its primary thread consults mid-turn. The team wants the agent on Claude Fable 5.2. Work through these items before saving.

1. **Change the advisor together with the agent model.** An agent on Claude Fable 5.2 or Claude Mythos 5.2 accepts just two advisor models: `claude-fable-5-2` and `claude-mythos-5-2`. Keeping `claude-opus-5-6` is not allowed.
2. **Expect a bad pairing to fail at save time.** The platform validates the pair when the agent is saved and answers an invalid one with a 400. The advisor has to meet a minimum capability bar, and the agent's model may equal its advisor in capability but not exceed it. The valid pairs mirror the executor-advisor table of the Messages API advisor tool.
3. **Do not plan on displaying the advice.** Agents on Claude Fable 5.2, Claude Mythos 5.2, Claude Fable 5.1, Claude Mythos 5.1, Claude Opus 5 and later, or Claude Sonnet 5.5 and later pair only with redacted advisors, whose advice the agent reads but the client cannot.
4. **Keep delegation switched off if the agent works alone.** In a `multiagent_20261001` block, `subagents` and `workflows` are on by default, so both need an explicit `disabled`.

The resulting definition in the Python SDK:

```python
agent = client.beta.agents.create(
    name="Backend engineer",
    model="claude-fable-5-2",
    system="You implement backend features end to end.",
    multiagent={
        "type": "multiagent_20261001",
        "advisor": {"type": "enabled", "model": "claude-fable-5-2"},
        "subagents": {"type": "disabled"},
        "workflows": {"type": "disabled"},
    },
)
```

Setting the advisor's `model` to `claude-mythos-5-2` would also be accepted.